Which OpenSSL flags produce a suitable signing authority? A developer at a language-tutoring marketplace needs to know, because she supplies the certificate authority (CA) and key for a Claude Enterprise MCP tunnel and is replacing them. With OpenSSL 3, in a new, empty directory, she runs:

```bash
(umask 077; openssl req -x509 -newkey ec -pkeyopt ec_paramgen_curve:secp384r1 \
  -pkeyopt ec_param_enc:named_curve -nodes -sha384 -days 1825 -keyout ca.key -out ca.crt \
  -config <(printf '%s\n' '[req]' prompt=no distinguished_name=dn x509_extensions=ca \
    '[dn]' 'CN=MCP Tunnel CA' '[ca]' basicConstraints=critical,CA:TRUE,pathlen:0 \
    keyUsage=critical,keyCertSign,cRLSign subjectKeyIdentifier=hash))
```

The result is `ca.key` and `ca.crt`, built on the `secp384r1` curve with SHA-384, valid for 1825 days and named `MCP Tunnel CA`. This CA serves the one tunnel only. The company CA stays out, because anyone able to read the namespace's Secrets (Kubernetes) or `data/` (Docker Compose) can read the deployed key.